**Q: I assume I have to run Promptfoo's init command first before I can use the evaluation in the claude-cookbooks RAG example. Right?**

No, that step can be skipped for this example. The README for the evaluation in Anthropic's Retrieval Augmented Generation (RAG) cookbook says you will not need to run this command:

```
npx promptfoo@latest init
```

The reason it gives is that the `evaluation` directory already contains an initialized Promptfoo config file, which it names as `promptfooconfig.yaml`. Because the configuration ships with the claude-cookbooks repository, you can move on to setting your API keys and running an evaluation from that directory.